Reachability should follow explicit configuration intent in both directions. A feature nobody enabled must be unreachable, which means checking enablement before attacker input is parsed at all. A feature switched on by the shipped defaults yet unused by default functionality belongs behind an opt-in, and where no option exists to gate it, the fix includes a new one that is off by default. The Claude Security plugin's Default Attack Surface Reduction stage sets these rules under its configuration gating axis, whose three steps are default-reachable, explicit opt-in only, and compiled out.